**A better bug finder that scores lower on one metric**

It is possible for a model to be better at finding bugs and still appear to catch fewer of them in an evaluation. Claude Sonnet 5 has improved bug-finding ability, but given review instructions that ask for restraint, it might keep findings below the stated bar out of its report. What it does report tends to be more often correct. In metric terms, that pattern is higher precision, as is typical, together with a possible fall in measured recall.